**Architecture decision record: a shared triage agent on Claude Managed Agents**

**Status:** accepted.

**Context.** Several internal services need Claude to sort incoming bug reports in the same way. Each service could carry a private copy of the prompt and tool settings, or all of them could share one definition. Claude Managed Agents is in beta.

**Decision.** We define one agent, which is the reusable and versioned resource that fixes persona and capabilities. It is created a single time. Services keep only its ID (the format looks like `agent_01HqR2k7vXbZ9mNpL3wYcT8f`) and reference that ID whenever they start a session, so no service restates the configuration.

**Model.** We chose `claude-sonnet-5-6` from the supported list. The alternatives open to us:

| Generation | Supported IDs |
| --- | --- |
| 4.x | `claude-opus-4-8`, `claude-opus-4-7`, `claude-opus-4-6`, `claude-opus-4-5-20251101`, `claude-sonnet-4-6`, `claude-haiku-4-5-20251001` |
| 5.x Opus, Sonnet, Haiku | `claude-opus-5-6`, `claude-opus-5-5`, `claude-opus-5`, `claude-sonnet-5-5`, `claude-sonnet-5`, `claude-haiku-5-5` |
| Fable | `claude-fable-5-2`, `claude-fable-5-1`, `claude-fable-5` |
| Mythos | `claude-mythos-5-2`, `claude-mythos-5-1`, `claude-mythos-5`, `claude-mythos-preview` |

**Consequences.** Sessions are stateful resources, and each transcript remains stored until we delete it. Removing a transcript is therefore an action that we take ourselves. Claude Managed Agents is also not eligible for zero data retention (ZDR). One exception exists, self-hosted Managed Agents under Legacy ZDR.